Budgets and transactions each give their name to one tool available to Claude after BILL is connected: `spend_list_budgets` for the first and `spend_list_transactions` for the second. No other tool among the ten carries the `spend_` prefix, so these two are the complete spend group of the read-only BILL integration in the Claude marketplace.